Aisha, a logistics programmer, stores her agent's lookup results in a dictionary keyed by function name. When Claude asks for the same function several times in one reply, each result overwrites the previous one.

The Claude API already supplies a better key. Every `tool_use` block, which is Claude's request to run a tool, carries its own unique ID beginning with `toolu_`, including repeated calls to one tool within a response. In the baseline run of the Claude Cookbook's Programmatic Tool Calling tutorial (November 24, 2025, `claude-sonnet-4-6`), the `get_expenses` call for ENG001 had the ID `toolu_01Wu8LLTT2sKTTqpVwGT65Lj`, while the one for ENG002 had `toolu_01KzjQ5mQJa9ocWjCGzYkD9F`.

Her application should return each output in a `tool_result` block whose `tool_use_id` matches the ID of the request. In Python, with `block` as the `tool_use` block and `result` as the function's output:

```python
tool_result = {
    "type": "tool_result",
    "tool_use_id": block.id,
    "content": str(result),
}
```